**Preserving local changes without losing the new release's changes**

Overwriting a file from a new self-hosted Claude Managed Agents archive with your modified older version throws away what the release changed in it. In a Docker Compose upgrade, reapply such edits to the new file instead. This rule covers edited archive files other than `.env` and `compose.config.yaml`, which are copied. Anything you added to the old Compose directory is also copied across, followed by a check that relative paths in your own Compose files still work.